**Tagging projects you can't edit**

In claude.ai, a person without edit access to a project has no way to set its tags. A job that tags projects organization-wide, private projects among them, needs a credential that isn't bound by that restriction. The Claude Admin API's project tags beta provides one: an Admin API key with the project tag scopes. Such a key both reads and writes tags across its organization, apart from the projects that answer with a `404` error.